A freelance developer named Tomasz is building a Zoom chat bot for a language school. The bot has to know which account installed it, which student record belongs to each person chatting, and how far each enrollment has progressed. He has an empty database and no layout yet.

A starting point appears in the database integration example of the team-chat skill in the Zoom plugin, a partner-built Claude plugin in the GitHub repository anthropics/knowledge-work-plugins. For a stateful bot, meaning one that stores information between messages, it suggests three tables:

- `installations` (account_id, bot_jid, created_at)
- `users` (zoom_jid, internal_user_id)
- `workflows` (workflow_id, status, payload_json)

Tomasz can record each install in `installations`. In `users`, he pairs a person's `zoom_jid` with the school's own identifier in `internal_user_id`. Each enrollment becomes a row in `workflows`, with its progress in `status` and its data in `payload_json`. The example offers these tables as suggestions.